**My Claude Code teammates keep asking for permission and it's driving me mad. Can I cut this down?**

Yes. Agent teams, the experimental Claude Code feature in which one lead session coordinates several teammate sessions, produce fewer teammate permission prompts when you pre-approve common operations in your permission settings. The timing matters: add the approvals before you spawn the teammates. Think about which operations the team will run over and over, allow those in your permission settings, and then ask the lead to start the team. Agent teams are disabled by default and are turned on with `CLAUDE_CODE_EXPERIMENTAL_AGENT_TEAMS=1` in settings.json or your environment.